**`advisor()` takes no parameters**

A call to the advisor tool, written `advisor()` in Anthropic's suggested coding prompt, carries no parameters. When the executor model makes the call, its conversation history is forwarded automatically to the higher-intelligence advisor model. That history includes the task, every tool call made and every result seen. The tool is a beta feature of the Claude Messages API, declared in `tools` with type `advisor_20260301`.